`claude_file_exported` is the Compliance API activity type, listed by `GET /v1/compliance/activities`, for files leaving Claude. It covers two cases: a file exported from Claude to an external storage destination, and a person using a Claude app to download a file from a chat's sandbox, whether the chat is their own or one shared with them. A download of several files at once produces a single activity. Downloads made by file ID are the exception and appear as `claude_file_viewed`.